**`--permission-mode auto` and the Agent SDK equivalents**

The `--permission-mode auto` flag starts a `claude -p` run in auto mode, where a classifier model reviews Claude Code's actions in place of permission prompts. Use it on Amazon Bedrock, Google Cloud's Agent Platform, Microsoft Foundry, or a signed-in Claude apps gateway session.

```bash
claude -p --permission-mode auto
```

Agent SDK runs on those platforms take the same value through a language-specific option. TypeScript spells it in camel case:

```typescript
permissionMode: "auto"
```

Python uses snake case:

```python
permission_mode="auto"
```